An elevator-maintenance firm's engineer is told to inventory what vouches for Claude's route to the work-order server. She plans to sample one running deployment per machine. The layout: two Helm installs in one cluster, a stopped Docker Compose install, a running one, and an extra host added to the running one.

Sampling is too little for step one of the Claude Enterprise MCP tunnel check, which prints the certificate authority (CA) fingerprint of each install of the tunnel. Stopped installs count, and so do installs that share a cluster or host.

- **Helm:** use each install's own name and cluster context, so both installs in the cluster are printed separately.
- **Docker Compose:** use each install's own deployment directory, including the stopped one's.
- **Added host:** it uses its first host's CA.

Her results begin the list that the Owner later compares with **Certificates**.